**Q: I assume I create the video helper, session and user objects myself with `new` in the Zoom Video SDK for Windows. Correct?**

No. The "SDK Architecture Pattern" guide in the partner-built Zoom plugin (anthropics/knowledge-work-plugins) describes the Zoom Video SDK as a tree of singleton objects, and it states the rule directly: "You don't construct these objects. You navigate to them." You obtain the root singleton from a function call, and everything else is reached from there through getter methods.

```cpp
IZoomVideoSDK* sdk = CreateZoomVideoSDKObj();
IZoomVideoSDKSession* session = sdk->getSessionInfo();
IZoomVideoSDKUser* myself = session->getMyself();
```

Here `CreateZoomVideoSDKObj()` returns the root, the root leads to the session, and the session leads to users. Helpers such as the video helper also hang off the root `sdk` object.